**`omitClaudeMd` for Claude Code subagents**

`omitClaudeMd` is a field that Claude Code 2.1.271, released September 14, 2026, added in two places: agent frontmatter and the JSON passed to `--agents`. It let custom subagents and plugin subagents run without loading the user, project and local CLAUDE.md files. One category was unaffected, because managed policy files continued to load even for a subagent that used `omitClaudeMd`.